Dana leads marketing at a beverage company. Her team wants Claude to build pitch decks and mock-ups in the brand's look, so she asks the administrator which switches are involved.

These are artifact features of Claude Desktop on 3P (third-party deployments), governed by six managed-configuration keys in the Capabilities category:

- `artifactsEnabled` ("Allow Artifacts")
- `liveArtifactsEnabled` ("Allow Live Artifacts")
- `artifactsDesignEnabled` ("Allow Design")
- `artifactsSlidesEnabled` ("Allow Slides")
- `artifactsDesignSystemsEnabled` ("Allow design systems")
- `artifactsDesignSystemPlugins` ("Design systems")

For decks the administrator looks at `artifactsSlidesEnabled`, for mock-ups at `artifactsDesignEnabled`, and for the brand's look at the two design-system keys. Every one of the six also works with the Admin Console. Unless a label in a key's entry says otherwise, it can also come from an MDM (mobile device management) profile, the local configuration file or a bootstrap server.